Setting a token budget for thinking on the Claude API, with `type: "enabled"` and `budget_tokens`, does not by itself give reasoning between tool calls. An extra beta opt-in supplies that behavior, called interleaved thinking, on Claude Sonnet 4.6, Claude Haiku 4.5, Claude Sonnet 4.5 and Claude Opus 4.5. Claude Opus 4.6 is absent from the list, since only adaptive thinking interleaves on it. The opt-in is the beta header `interleaved-thinking-2025-05-14`. Developers on Claude Sonnet 4.6 should note that it is deprecated for that model, which also offers adaptive thinking with automatic interleaving.